**Q: With no API key inside the app, how does Anthropic tell my real app from a tampered copy, and how does it know whom to charge?**

Under App Attest authentication for the Claude API, the proof comes from Apple. You register your iOS or macOS app in the Claude Console, and each installation then uses Apple's App Attest service to show that it is a genuine, unmodified build of that registered app. Once it has, Anthropic issues the device a short-lived access token. Calls made with that token bill their usage to your workspace, which answers the billing half of your question.

Apps get this through the Claude for Foundation Models Swift package, currently in beta and requiring the OS 27 betas.